Five engineers ask for API access to review which hosts Claude may contact from Slack. Listing a Claude Tag Bundle's domain entries, its rules that allow or block hosts, takes only read permission. The ability to change them is more sensitive: it covers allowing additional hosts and removing any block that isn't read-only, including a colleague's. In the beta Claude Tag API, which only Claude Enterprise organizations can use, that power comes with an Enterprise Admin API key scoped `write:claude_tag`. Keep the group holding that key small.